A team that wants an engineer to sign off on each deployment command an agent issues needs a guaranteed pause before execution. Server-side evaluation in the Claude Managed Agents beta, called `auto`, gives no such guarantee: it is not a human checkpoint, and calls it lets through proceed unreviewed, with effects that may be impossible to undo. The permission policy that makes each call wait for your approval is `always_ask`, so configure it on the tool that needs review.